The parameters `temperature`, `top_p` and `top_k` cannot be set on Claude Sonnet 5.5. A request to this model (ID `claude-sonnet-5-5` on the Claude API) that sets any one of the three returns a 400 error. Code being pointed at Claude Sonnet 5.5 should therefore leave all three of these fields out of the request.